**Q: wander-onboarding in the Wander.md plugin: what's it for?**

It starts a person on Wander. The Claude marketplace listing for the Wander.md plugin says wander-onboarding does three things: it lists the vaults that the connection can see, it offers a new vault when there is none, and it explains how writes and undo work. The listing says to use it when the person first asks about Wander. Ongoing work on the notes, such as searching, creating and editing them, belongs to a different component of the same plugin, wander-notes.